**Q: If I turn on tool-result clearing for long commerce-agents sessions, my stored history stays as it is, correct? And what threshold should I pick?**

Correct. In anthropics/commerce-agents, the setting is `clear_tool_results_above_tokens` in `commerce_common/config.py`, meant for deployments whose sessions run long. It is 0 by default because the feature is in beta. Past that many input tokens, the API clears the oldest tool results from its own copy of the conversation, server-side, so your stored history and its thinking blocks are untouched.

Clearing has a cache cost: each one re-reads the messages after the cleared results instead of taking them from cache. The `commerce-prompt-caching` skill therefore says the trigger belongs near the API's 100,000 default. `docs/deployment.md` has the header and the platforms.